Anthropic's "The Founder's Playbook: Building an AI-Native Startup" uses contract review to illustrate what makes a hypothesis testable. It calls "Contract review takes too long" not meaningfully testable. Its contrasting example, labeled very testable, reads: "In-house legal teams at mid-market companies spend 3+ days per contract review cycle because redlines are managed across email threads rather than a single version-controlled document." The sentence is a sample hypothesis for a founder's exercise with Claude, not a research finding.